**Handling calls to a tool added after the first turn**

Calls to a tool defined mid-conversation arrive as ordinary `tool_use` blocks, the same as calls to tools listed in `tools`, so this Python loop reads both:

```python
for block in response.content:
    if block.type == "tool_use":
        print(block.name, block.input)
```

To make `db_query` callable by `claude-opus-5-6` on the Claude Messages API, send the request through `client.beta.messages.create` with `betas=["inline-tools-2026-09-15"]` and append the message below. The tool is available from that point onward. The wrapper that carries it is the beta `tool_definition` object.

```python
{"role": "system", "content": [{
    "type": "tool_addition",
    "tool": {
        "type": "tool_definition",
        "definition": {
            "name": "db_query",
            "description": "Run a read-only SQL query against the analytics database.",
            "input_schema": {
                "type": "object",
                "properties": {"sql": {"type": "string"}},
                "required": ["sql"],
            },
        },
    },
}]}
```